**New here. The Anthropic Java client builder has both `apiKey()` and `authToken()`. What's the difference, and which do I call?**

They accept different kinds of credential. `apiKey()` takes a Developer API key. `authToken()` takes an access token, such as one that Workload Identity Federation issues. Choose the method that matches what you hold. With a Developer API key, the code is:

```java
AnthropicClient client = AnthropicOkHttpClient.builder()
    .apiKey("my-anthropic-api-key")
    .build();
```

With an access token, call `authToken()` on the builder in place of `apiKey()`. These methods are for passing a credential yourself. You can also skip both, since `fromEnv()` can find a credential from a CLI sign-in or Workload Identity Federation. A client with no credential at all gets a 401 error from the Claude API.